Deleting the cached UIFlow 2.0 firmware image used for provisioning an M5Stack board does no harm at any time: the next run simply re-downloads it. The binary sits in the system temp directory, where it is kept between runs after being located through the M5Burner manifest API. The script responsible is `fetch_firmware.py`, one stage of the m5-onboard skill in Anthropic's cwc-makers plugin.